Gwen leads a newsroom's research desk and asks the IT team how often each reporter's Claude work involves looking things up on the web. The team has been surveying reporters by email to estimate it.

The newsroom is on a Claude Enterprise plan and already pulls the Claude API's legacy Get Per-User Token Usage report, `GET /v1/organizations/analytics/user_usage_report`, with a `read:analytics` key. Besides token counts, each row carries activity counts:

```json
"requests": 128,
"server_tool_use": {
  "web_search_requests": 10
}
```

The `server_tool_use` object holds server-side tool metrics, and its `web_search_requests` field is the number of web searches made, which answers Gwen's question. The `requests` field is the number of API requests in the row's scope and can be null, so code must allow for that. For sandbox or code-execution events it counts execution spans rather than HTTP requests. New integrations should use `GET /v1/organizations/analytics/usage`.